# Design Note: Prompt Caching for a Document Chat Assistant Built on Claude

**Context.** The assistant lets a user paste in a long report and discuss it with Claude over several turns. The report travels in the user's first message.

**Problem.** A follow-up request in a Claude conversation includes the original user message, Claude's previous response and the new message. The report is therefore sent again when the user replies. Without prompt caching, Claude discards all the computational work it did on the input once a response is sent, and none of it is available for the next request. Claude must then reprocess the original message, report included, even though it analyzed that exact content moments before.

**Decision.** Use prompt caching, the Claude feature that keeps preprocessing work in a cache instead of throwing it away.

**How it applies here.** The cache behaves like a lookup table. It pairs the first message with the work Claude did on it: tokenizing (breaking text into smaller units), creating embeddings (mathematical representations of each token) and adding context from surrounding text. When that message appears again in a follow-up request, the paired work is reused.

**Why this product fits.** Prompt caching is particularly valuable where users frequently reference the same documents, continue conversations, or iterate on similar prompts within a short timeframe. A session in this assistant involves all three: one report, an ongoing chat, and requests that the user refines turn by turn.

**Constraints to respect.**

- The application resends the first message unchanged, because the cache works on exact matches.
- Savings are expected only during active exchanges. The Claude Academy course "Claude with Google Cloud's Vertex AI" gives the cache a lifespan of 5 minutes.